# Memo to finance: budgeting for Claude Sonnet 5.5 and Claude Opus 5.5

**Subject:** why cache reads get their own budget line

Engineering is evaluating two Claude models for a coding agent. Prompt caching lets repeated input be billed as a cache read instead of at the input price. The cache-read rate differs by model, so one blanket assumption will not work. All measurements below are Anthropic's, on a 478-problem subset of the SWE-bench Pro coding benchmark, and are not forecasts for our tasks.

**Caching stays on.** Re-priced from recorded token counts at default effort, an uncached Claude Opus 5.5 (`medium`) would cost 3.3 times as much. An uncached Claude Sonnet 5.5 (`high`) would cost 3.1 times as much, given cache reads at $0.10 USD per million tokens. Effort is the per-request setting that trades cost for intelligence.

**Check which rate a spreadsheet uses.** At Sonnet 5.5's launch cache-read price, $0.20 USD per million tokens, the same multiple is 2.8. Cheaper reads make caching worth more.

**Against the previous versions.** Sonnet 5.5 charges what Claude Sonnet 5 charges, apart from cache reads at half the price. Opus 5.5's token prices are under Claude Opus 5's, with cache reads falling furthest.

**Between the two candidates.** At defaults, Opus 5.5 cost about twice as much as Sonnet 5.5, solved about 5 percentage points more problems, and did slightly more work per task. Volumes shift if engineering lowers effort: Opus 5.5 at `low` used a little over a third of the cache reads and a little over half the output tokens of Sonnet 5.5 at its default. Ask for the effort level along with the model name on every budget request.